A database administrator is clearing out an obsolete Grafana dashboard and wants to save its complete definition, along with the folder it lived in, before removing it.

One path in the Grafana HTTP API covers both steps, according to the grafana-api skill reference in Anthropic's claude-tag-plugins repository. The dashboard is addressed by its `uid` identifier:

```
GET /api/dashboards/uid/{uid}
DELETE /api/dashboards/uid/{uid}
```

The `GET` response has two parts. The full dashboard JSON sits under `.dashboard`, and `.meta` holds the folder, permissions and version. He stores both, since `.dashboard` is the definition and `.meta` records the folder he wanted to remember. Sending `DELETE` to the same path then deletes the dashboard. Both calls go to `${GRAFANA_URL}` with the header `Authorization: Bearer ${GRAFANA_TOKEN}`.